**Marketplace sync and Bedrock sign-in behind a per-host proxy script**

At a retail chain, the proxy script routes AWS hosts through one proxy and the internal plugin catalog through another. The cloud administrator rolling out Claude Desktop on 3P with Amazon Bedrock wonders whether she must merge the two rules.

She can keep them. Sync of the plugin marketplaces an organization configures, and the `aws` CLI calls the app makes for Bedrock sign-in, both use the app proxy, resolved for the specific host. The app proxy is the one from `egressProxyUrl` or `egressProxyPacUrl` if set (Claude Desktop 1.44121.1 or later), and otherwise from the OS proxy settings.

With a PAC (proxy auto-configuration) script, the marketplace host and the AWS host each get the answer that the script gives for them. If sync or sign-in fails, she checks what the script returns for that host, not for the inference endpoint.